Checking that a question reached the right document agent only takes a look at the start of the printed output. In the Claude Cookbook's LlamaIndex multi-document agents notebook (Python, March 2, 2024, LLM `claude-opus-5-5`), each city has its own `ReActAgent`, and a top-level engine picks one per query. A question about Boston's sports teams opened with "Retrieval entering Boston: ReActAgent", followed by a "Retrieving from object ReActAgent with query ..." line. Both come from the verbose trace, and the engine is set up as follows.

```python
query_engine = vector_index.as_query_engine(similarity_top_k=1, verbose=True)
```